The notify-templates skill of the StockPilot workshop sends a notification by appending directly to `/mnt/user/sinks/outbox.jsonl` through Bash. The file is JSONL, meaning one JSON object per line, and the example object has the fields "channel", "sku" and "message":

```bash
python -c 'import json; print(json.dumps({"channel": "ops", "sku": "SKU-0012", "message": "..."}))' \
  >> /mnt/user/sinks/outbox.jsonl
```

The skill calls for Python's `json.dumps` so that newlines in the message are escaped. It warns that a raw `echo` would break the JSONL.